Players at an escape-room venue ask for hints on a tablet, and a Ruby backend relays each request to a Claude Managed Agents (beta) session. The backend builds its requests from plain hashes. After upgrading to Ruby SDK v2, which uses Claude API version 2026-10-21, the developer wonders whether the repeated labels in those hashes are now redundant.

They are still required. Requests written as hashes are unchanged in v2, so both the event and the content block inside it carry a `type`:

```ruby
client.beta.sessions.events.send_(
  session.id,
  events: [{type: "user.message", content: [{type: "text", text: "Hello Claude!"}]}]
)
```

A neighboring call does get shorter. When the backend adds a room's puzzle notes to the session through `client.beta.sessions.resources.add`, the `type:` keyword of that method has a default and can be left out.